**Switch to user view** is a link in the page footer of the Claude for Government web portal. Organization owners use it to reach their own account pages, and it can be used at any time. Owners need the link because signing in to the web portal places them in the organization admin area instead of the Account portal, which holds a person's own details, usage, and sessions.